# How configuration mistakes surface on Claude Platform on AWS

A misconfigured deployment of Claude Platform on AWS does not report every problem in the same way or at the same moment. Knowing the pattern narrows the search.

Missing values make the SDK client fail. The client (`AnthropicAWS` in Python, in beta) takes its workspace from `ANTHROPIC_AWS_WORKSPACE_ID` and its region from `AWS_REGION`, unless `workspace_id` or `aws_region` is supplied at creation. With no workspace ID, or with no region when one is needed, the result is an error.

Signing mismatches are reported vaguely. cURL signs requests with AWS SigV4 through the `--aws-sigv4` option, whose value has the shape `aws:amz:<region>:<service>`. The service part must read `aws-external-anthropic`, and the region part must agree with the endpoint URL. Getting either wrong brings back a generic signature rejection that gives no specific diagnostic.

One plausible way to get the service part wrong is to borrow a similar name from networking. AWS PrivateLink connects a VPC to the platform through an interface VPC endpoint, created in the workspace's region with the service name `com.amazonaws.{region}.aws-external-anthropic`, for instance `com.amazonaws.us-east-2.aws-external-anthropic`. That longer string is for creating the endpoint, while the signature uses the short service name.

Key policy errors appear late. For customer-managed encryption keys (CMEK), an AWS KMS key is first registered and then attached to a workspace, either in the Claude Console or through the external key endpoints that IAM actions authorize. No separate validation step exists. Attaching triggers an encrypt/decrypt round that implicitly validates the key, so a faulty policy is exposed at attachment instead of at registration.